Typed JSON from Claude in Java starts with a class whose fields name the data you want. The Claude Java SDK turns that class into a JSON schema and validates the schema locally, refusing constraints the Claude API does not support instead of transforming them. The builder method that accepts the class is `outputConfig()`, and using it changes the built type to `StructuredMessageCreateParams<T>`.

```java
static class Booking {
    public String guest;
    public boolean breakfast;
}

StructuredMessageCreateParams<Booking> params = MessageCreateParams.builder()
    .model(Model.CLAUDE_OPUS_5_6)
    .maxTokens(1024)
    .addUserMessage("Extract the booking: Lee Park, room with breakfast.")
    .outputConfig(Booking.class)
    .build();
```

This is the Java form of JSON outputs, one of the two structured outputs features.